Picture a desktop agent that runs Claude Mythos 5.1 with the computer use tool on the Claude API and is about to move to Claude Platform on AWS. The model has to change, because that platform lists no Claude Mythos model for computer use. The replacements with available (non-beta) status on its Messages API are Claude Haiku 5.5, Claude Sonnet 5, 5.5 and 5.6, Claude Opus 4.8, 5, 5.5 and 5.6, and Claude Fable 5, 5.1 and 5.2. Any of these can take screenshots and send mouse and keyboard actions on Claude Platform on AWS.